# The life of a Zoom RTMS connection, step by step

The partner-built Zoom Plugin in Anthropic's knowledge-work-plugins repository is a Claude plugin for planning, building and debugging Zoom integrations. Its file `partner-built/zoom-plugin/skills/rtms/references/connection.md` documents the WebSocket connection protocol for Zoom RTMS, through which an app receives media data as numbered messages. Every message carries a `msg_type` that identifies it. The reference gives this order of events:

1. **Webhook.** The app receives `meeting.rtms_started`, `webinar.rtms_started` or `session.rtms_started`.
2. **Extraction.** From the payload it takes `server_urls`, the stream ID, and `meeting_uuid` or `session_id`.
3. **Signing.** It generates an HMAC-SHA256 signature.
4. **Signaling connection.** It opens the signaling WebSocket and sends a handshake request (msg_type 1).
5. **Media address.** The server's handshake response (msg_type 2) returns the media server URL.
6. **Media connection.** The app connects to one or more media WebSockets and sends a media handshake request (msg_type 3) that asks for specific media types.
7. **Confirmation.** A media handshake response (msg_type 4) confirms the subscription.
8. **Ready signal.** The client sends Ready to Receive (msg_type 7).
9. **Data.** Media then arrives under five types: 14 for audio, 15 for video, 16 for screen share, 17 for transcript and 18 for chat.
10. **Heartbeats.** The server sends Keep Alive Requests (msg_type 12), and the client answers each with a Keep Alive Response (msg_type 13).

The reference calls the heartbeat mandatory. Its sample handler copies the `timestamp` of the incoming request into the reply:

```javascript
if (msg.msg_type === 12) {  // Keep Alive Request
  ws.send(JSON.stringify({ 
    msg_type: 13,  // Keep Alive Response
    timestamp: msg.timestamp 
  }));
}
```